**Claude used to speak up more**

Wen, an HR generalist, remembers Claude volunteering answers in the benefits channel on Slack when it first joined. The team mostly scrolled past those replies, and now they seem rarer. Nobody changed a setting, and the channel still uses the default **Respond automatically** option.

Claude Tag adjusts to how a channel treats it. It records in channel memory whether people in the channel act on its unprompted replies, meaning replies to messages nobody tagged it in, or ignore them. In a channel that ignores them, it replies less.

If Wen wants more participation, she can tell Claude in that channel which kinds of untagged messages to answer and ask it to remember, for example questions about enrollment dates. For any single question that needs an answer, including `@Claude` guarantees a reply.